**Update Plugin leaves installation settings alone**

Update Plugin (`POST /v1/organizations/plugins/{plugin_id}`) in the Claude Enterprise Plugins API selects and pins the version of an organization-owned Plugin that members are served. It does not write installation settings. Those are written at a separate path under the same Plugin: `/v1/organizations/plugins/{plugin_id}/installation_settings/{target}`.